Literature reviews are the core of a research assistant for graduate students. It searches, skims long result lists, refines the query and searches again, and the context fills with abstracts that turn out to be irrelevant.

This pattern is a strong fit for programmatic tool calling on the Claude API. Claude writes code that calls the search tool within a code execution container, which needs `code_execution_20260120` or a later tool version in the tool's `allowed_callers`. Agentic search and retrieval suits it when iterative querying and result filtering dominate the work.

The other two strong fits appear here too. Fan-out or parallel operations across many items, such as looking up 20 records or checking 50 endpoints, match fetching citation details for a batch of papers. Large results that code can filter, aggregate or summarize before they reach Claude's context match the long abstract lists.